**Returning a tool's output to Claude from Python**

Once a tool has run without failing, its output must be packaged for the Claude API. Serialize the value with `json.dumps` and place it under `content`, record the requesting block's ID under `tool_use_id`, and mark success by setting `is_error` to `False`. A dictionary built this way from the request (`tool_request`) and the value (`tool_output`) is a tool result block, identified by the type `"tool_result"`.

```python
{"type": "tool_result", "tool_use_id": tool_request.id, "content": json.dumps(tool_output), "is_error": False}
```